The `sections` of the science teacher plan (`id: teacher_plan`) in Anthropic's `k12-lesson-differentiation` skill are defined by a markdown outline. Each `##` heading becomes one section, and the body under it becomes that section's blocks. Headings in the outline include:

```markdown
## Learning Objective
## Three-Dimensional Map
## Tier Grouping
```

Three block types are assigned: `from_shared` blocks for the PE (Performance Expectation), misconceptions and exit ticket, `phase_header` blocks for phases, and `labeled` blocks for the bold fields.